**The Building Effective Agents Cookbook: an overview**

Anthropic's GitHub repository anthropics/claude-cookbooks, a collection of code and guides for developers who build with Claude, has a directory at patterns/agents that holds the Building Effective Agents Cookbook. This cookbook is the reference implementation for "Building Effective Agents," a blog post by Erik Schluntz and Barry Zhang that is published at anthropic.com/research/building-effective-agents. The post discusses common agent workflows, and the cookbook supplies example implementations of them that are described as minimal.

Five workflows are named in the cookbook's README, and they are sorted into two categories. The first category is called Basic Building Blocks and the second is called Advanced Workflows.

Three workflows belong to the Basic Building Blocks:

- Prompt Chaining
- Routing
- Multi-LLM Parallelization

The remaining two are the Advanced Workflows:

- Orchestrator-Subagents
- Evaluator-Optimizer

A reader who has finished the post by Schluntz and Zhang can therefore use the two categories as a map of the example code. Prompt Chaining, Routing and Multi-LLM Parallelization count as the basic tier, while Orchestrator-Subagents and Evaluator-Optimizer are classed as advanced.